Tenant separation in self-hosted Claude Managed Agents is done with separate deployments. Give each tenant its own deployment, with its own database, server API key and workers (the programs that run the agent's tools in sandboxes). Workloads at different trust levels need the same treatment, one deployment per level, set up as for a tenant. Examples are trusted and untrusted code, or workers that reach systems that only some callers may use.